Threshold compaction, a beta feature of the Claude API that condenses older conversation context once input tokens reach a trigger, writes its summary with the model named in the request. If a Messages API call sets `model="claude-opus-5-6"` and includes a `compact_20260112` edit, Claude Opus 5.6 produces the summary as well as the reply. The feature has no setting for picking a separate summarization model, cheaper or otherwise.